A site reliability engineer is filling in a runbook table for the automation that edits her company's Claude Workspaces. The 400 and 409 rows are done, and she needs to know which other statuses have codes of their own.

For the Claude API's beta Update Workspace endpoint, `POST /v1/organizations/workspaces/{workspace_id}`, two statuses remain. HTTP 403 has a single code, `sandbox_egress_restricted`. HTTP 503 has two codes, `authorization_check_unavailable` and `change_outcome_unknown`. All three appear in the response body as the value of `error.details.error_code`.

Because the two 503 failures share a status, her monitoring has to read the body to tell them apart. The runbook also needs a row for the Claude API's general HTTP errors, which this endpoint can return as well.